**We're barely sending any traffic, yet pulling one huge local session transcript from the Compliance API gave us a 429 with `transcript_read_server_busy`. Did we blow through our rate limit somehow?**

That code does not mean your organization exceeded a rate limit. `GET /v1/compliance/apps/sessions/local/{session_id}/messages` (Claude Enterprise only; it serves transcripts of sessions on users' machines) can answer a read of a very large session with a 429 whose `error.details.error_code` is `transcript_read_server_busy`.

Retry it. Read the `retry-after` header, wait that many seconds, and send the identical request again. If the request had a `page` value, keep the same one. Handle this separately from the 400 saying a page is too large to read, which large sessions can also trigger and which should not be retried.